**Summarizing history without orphaning a call**

A conversation on the Claude API may need compacting while an async tool call is unfinished. Deleting the older messages at that moment would take away what the call needs in order to accept results. Keep everything before the `compaction` block whenever a call was in progress there, and don't treat the end of the call as permission to delete. With no call running at the block, dropping is normally fine. The supported mechanism is compaction at a token threshold, the `compact_20260112` edit, which is separate from the `compaction` parameter.